Use `agent_identity.published_key_files` when you rotate the key that signs agent tokens in self-hosted Claude Managed Agents. It takes the paths of extra PEM public keys for the key set. Two limits apply. A listed key isn't thereby used for signing, and editing the list changes nothing on your web host by itself. Give the list to `export-issuer`, publish its files again, and update the key set at each URL that serves your keys.